**Where do my Google Cloud project and workspace go in a request to Claude Models on Google Cloud (Anthropic managed)? Headers, body, query string?**

They go in the URL path. Claude Models on Google Cloud (Anthropic managed) is the Claude API run by Anthropic and reached through your Google Cloud project, and its base URL names three things: the project, a location, and the workspace.

```text
https://claude.googleapis.com/v1/projects/{project}/locations/global/workspaces/{workspace}/invoke
```

After `/invoke`, add the ordinary Claude API path. With project `my-project-id` and workspace `wrkspc_01AbCdEf23GhIj`, the Messages API lives at:

```text
https://claude.googleapis.com/v1/projects/my-project-id/locations/global/workspaces/wrkspc_01AbCdEf23GhIj/invoke/v1/messages
```

Routes under `/v1/organizations/`, `/v1/user_profiles` and `/v1/compliance/` are the exception: their base URL has no workspace segment.